Code review on a comic-book pricing tool flags three hard-coded strings next to the Claude call: an identifier, a data-center location and a secret. The reviewer wants them moved out of the repository.

SDK clients for Claude Platform on AWS, the Anthropic-operated offering accessed through an AWS account, can take all three from environment variables. `ANTHROPIC_AWS_WORKSPACE_ID` holds the workspace ID. `AWS_REGION` holds the AWS region of that workspace, since each workspace is bound to a single region. The clients read both automatically:

```bash
# Replace these values with your workspace ID and its AWS region
export ANTHROPIC_AWS_WORKSPACE_ID='wrkspc_01AbCdEf23GhIj'
export AWS_REGION='us-west-2'
```

The third variable, `ANTHROPIC_AWS_API_KEY`, holds the API key generated in the AWS Console. It applies when the tool uses API key authentication instead of SigV4 request signing.